Requests that a project sends to non-Anthropic services with `httpx` need no change for `anthropic` Python SDK 1.x. The concern is narrower: 1.x replaced `httpx` with the maintained fork `httpx2`, so the modules that matter are those which might pass an `httpx` object into the SDK. Candidates are found by their import lines, which start in one of two ways:

```
import httpx
from httpx
```

Each module found is read before editing, to tell SDK use from unrelated use.